Last month's evaluation of a brewery-scheduling app's bug-finding agent looked better than this month's, and nobody changed the prompt. The developer is tempted to discard the weaker batch.

Anthropic saw a similar shift in its defect-search benchmark on Claude Managed Agents and kept everything. Claude Sonnet 5.5 alone ran three times in October 2026 and scored F1 0.783 to 0.788. Its seven November 2026 runs scored 0.669 to 0.775, every one below the October figures. The cause is not known, and all ten runs count toward the reported mean of 0.760.

Cost moved as well. Claude Fable 5.1 directing Claude Haiku 5.5 subagents (helper agents) cost $85.77 USD per run in October and $89.06 USD in November.

The brewery developer can handle it the same way: repeat each configuration, record run dates, report the mean together with the range, and leave the low runs in.